Infringement can be noticed when an invention shows up somewhere outsiders can look. Network traffic or integration docs expose a published API, SDK or protocol. A distributed binary can reveal compiled code through distinctive signatures, a physical mechanism in a distributed product can be reverse-engineered, and a consumer product can display the invention directly. All four earn the ✓ high-detectability rating in Screen 5 of the invention-intake skill, part of the ip-legal plugin in Anthropic's claude-for-legal repository.